**Q: Reviewing a colleague's Claude Code hook script, I flagged the unquoted variables as an injection risk. Was I right to?**

You were. The plugin-dev hook-development scripts README, in the anthropics/claude-plugins-official repository, lists injection vulnerabilities as a common issue, and its first instruction is to always quote variables, as in `"$variable"`. It gives three more measures: use `set -euo pipefail`, validate all input fields, and run the linter to catch issues. The linter is `hook-linter.sh`, whose checks include variable quoting for injection prevention, `set -euo pipefail` usage and input validation. Your colleague can run it like this:

```bash
./hook-linter.sh my-plugin/scripts/my-hook.sh
```